**Two Kinds of Gap in a Request for Quotation**

A request for quotation (RFQ) in make-to-order manufacturing has no standard format, and most arrive incomplete. The `customer-inquiry-intake` skill in Anthropic's Claude for Manufacturing plugin, published in the anthropics/claude-plugins-official repository, sorts an RFQ's gaps into two lists, which it calls registers.

The missing register holds requirements that were never stated. These call for a question to the customer. The ambiguous register holds requirements that were stated two different ways, and these call for a decision. Both registers record why each item matters, and the ambiguous one also lists every value found, each with its source.

The skill forbids Claude from settling a conflict quietly. When two values disagree, Claude may not default to the later one, and it may not default to the stricter one. Both values remain in the register.

Two facts about a drawing go into the missing register every time. The first is a drawing or part that carries no stated revision: a quote must say which revision it is priced to, and until the customer supplies one, nobody can. The second is a change that the customer describes as pending, such as "engineering may change the port thread." The skill treats this as a risk to the revision being quoted and cites the customer's own words as its source. Both items become questions to the customer.

Those questions are drafted as an email that the estimator can send, not as a bulleted list of field names. They follow the order in which a person would ask them, and they carry enough context for the customer to answer without opening the file again.